The Computer Toolset Quickstart README, in anthropics/claude-quickstarts, carries a safety warning. What is on the screen steers what the model (`claude-sonnet-5-5` by default) does next, and a focused terminal runs whatever it types. The quickstart should therefore run against a throwaway desktop inside a sandbox, not one's own. Its VNC server has no password, so it should stay on localhost with `-localhost`. From a container, the port should be published to the host's loopback only:

```
-p 127.0.0.1:5900:5900
```

Before pointing it at anything else, the README says to read "Running a computer toolset safely" in the SDK's tool helper docs.